**Q: Why is there no CEO or management section on my tear sheet from the S&P Global skill? And can it show who owns the company?**

According to Data Integrity Rule 10 of the tear-sheet skill (S&P Global plugin, anthropics/financial-services), no S&P Global tool returns executive or management data. Claude must not fill in management names, titles or biographical details from training data, since that would break the rule that S&P Global tools are the only source and would produce stale information. If a template contains a management section, it is omitted entirely.

Ownership is conditional. Institutional holders, insider % and PE sponsor may be included only if the tools return them, gated with "data permitting."